**Q: Claude Code keeps picking the wrong skill, and sometimes ignores the one I wrote for exactly this job. Why?**

Look at the descriptions first. Claude Code shows Claude each skill's name and description, and Claude matches your task against those descriptions to decide which skills are relevant. When descriptions are vague or overlap with each other, Claude may load the wrong skill or miss one that would help. Rewrite them so that each one states specifically what it covers and doesn't echo its neighbors.

When you already know which skill you want, skip the matching and invoke it with `/<name>`. Typing `/deploy`, for example, tells Claude to use that specific skill.